Reviewing the work he delegated to Claude, Sergei notices `#2048` at the far right of one line. He takes it for an error code or some extra status marker and starts searching his logs for the number.

It's a link. In Claude Code's agent view (research preview, opened with `claude agents`), a `#N` or `!N` label at the right edge of a row points to the session's pull request or merge request. Claude Code writes `#` for a pull request and `!` for a GitLab merge request.

```text
Ready for review
  ∙ jump physics              Opened PR with collision fix                 #2048  2h
```

The label isn't part of the state icon, which is the symbol at the start of the row. Sergei follows the link to review pull request 2048.